Priya founded a small software company and has three pay questions this week: what to offer a new designer, whether a longtime engineer is underpaid, and how large a stock grant should be. All three fall under `comp-analysis`, a skill in the HR plugin (`human-resources`) in Anthropic's GitHub repository anthropics/knowledge-work-plugins.

The skill analyzes compensation in three ways: benchmarking, band placement and equity modeling. Its stated purpose is to help benchmark pay against market data for hiring, retention and equity planning, which matches Priya's three questions. She installs the plugin with two commands:

```bash
claude plugin marketplace add anthropics/knowledge-work-plugins
claude plugin install human-resources@knowledge-work-plugins
```

The HR plugin is designed primarily for Cowork, Anthropic's agentic desktop application, and it also works in Claude Code.